**Network address requirements for an MCP server behind a Claude Enterprise tunnel**

*First time doing this. Can the tunnel forward to any host my network can reach?*

Not any host. The proxy in the tunnel stack applies two conditions. It connects to MCP servers over IPv4 only, and it connects only to addresses within an allowed range.

Out of the box, the allowed ranges are just the RFC 1918 private ranges. A server at any other address is rejected, and the proxy log shows:

```
IP validation failed
```

If your MCP server sits outside the private ranges, allow another address range that covers it. The IPv4 condition still holds for that server, so confirm that it has an IPv4 address.